Scanning Claude's replies for the word "done" is how a tutoring marketplace's developer detects that a revenue script has finished. It misfires often, and he never sees what the script printed.

The Claude API marks completion explicitly in programmatic tool calling, the feature in which Claude's code calls your tools from a code execution container. After every tool call has been answered and the code ends, the response includes this block:

```json
{
  "type": "code_execution_tool_result",
  "tool_use_id": "srvtoolu_xyz789",
  "content": {
    "type": "code_execution_result",
    "stdout": "Analysis complete. Top 5 customers identified from 847 total records.",
    "stderr": "",
    "return_code": 0,
    "content": []
  }
}
```

Its `tool_use_id` is the `srvtoolu_...` ID of the code execution call. The nested `code_execution_result` supplies `stdout`, `stderr`, `return_code` and `content`, so he can read the printed output directly. The feature needs `code_execution_20260120` or later and a supported model such as `claude-opus-5-6`.